An operations engineer at a freight company, Tomasz, logs every failed Python run by Claude under a single label, "failed". His dashboard cannot tell a run that took too long from a bad input.

The Claude Messages API already separates these cases. When a `code_execution_tool_result` block reports a failure of the code execution tool, its `content` is a `code_execution_tool_result_error` object, and that object's `error_code` has four possible values: `invalid_tool_input`, `unavailable`, `too_many_requests` and `execution_time_exceeded`. Tomasz can replace his one label with four counters, keyed on that string. The same four values are the ones allowed when his service sends the block back in the `messages` array of a later `POST /v1/messages` request.

```json
{
  "type": "code_execution_tool_result_error",
  "error_code": "execution_time_exceeded"
}
```